Command injection is the risk a local MCP server faces when it spawns processes, and the `build-mcpb` security reference in Anthropic's `mcp-server-dev` plugin gives one firm rule for it: never pass user input through a shell. It contrasts two calls:

```typescript
// ❌ catastrophic
exec(`git log ${branch}`);

// ✅ array-args, no shell
execFile("git", ["log", branch]);
```

A server that wraps a CLI should build the full argv as an array. If the tool accepts flags at all, each flag should be validated against an allowlist.